**Isn't the idle sign-out default 24 hours?**

*I've always told people Claude for Government signs you out after a day of inactivity by default. Our tenant shows 1,440 minutes, but a colleague says the default is 12 hours. Who's right?*

Your colleague is right about the current default, and your tenant's number also makes sense. **Session idle timeout**, the setting for how long a member can be inactive before being signed out, now defaults to 720 minutes (12 hours). The default used to be 24 hours.

Tenants that were on that earlier default kept it as a saved value of 1,440 minutes. So the 1,440 minutes your tenant shows is a stored setting at the tenant level, not today's default.